**Setup ran with the new CA we supplied for our MCP tunnel. How do I check the result, and what if the check fails?**

Verify the Claude Enterprise MCP tunnel's stored `tls.crt` against the new certificate authority (CA), working from the directory with the new `ca.crt`. On Helm, in each cluster:

```bash
kubectl -n mcp-tunnel get secret mcp-tunnel -o jsonpath='{.data.tls\.crt}' | base64 -d |
  openssl verify -no-CApath -no-CAstore -CAfile ca.crt
```

On Docker Compose, on the host where setup ran, substituting your deployment directory:

```bash
sudo cat /path/to/mcp-tunnel/data/tls.crt | openssl verify -no-CApath -no-CAstore -CAfile ca.crt
```

Anything but `OK` means you revoke nothing. Fix any setup error and repeat the step that issues the certificate. While repeating it, leave the old Secret name in your records as it is, even though that step tells you to record a name.